After a merger, an engineering director inherits teams with very different setups. Some have claude.ai accounts, some hold API keys, others live on Microsoft, Amazon or Google clouds, and one sits behind a self-hosted gateway. She asks whether a single coding tool can accept all of these ways of signing in.

Claude Code supports these authentication types:

- claude.ai credentials
- Claude API credentials
- Microsoft Foundry Auth
- Bedrock Auth
- Vertex Auth
- Anthropic profile credentials and Workload Identity Federation credentials
- Claude apps gateway session tokens

Her account holders use claude.ai credentials, and her key holders use Claude API credentials. The cloud teams use Foundry, Bedrock or Vertex authentication, following that provider's setup and setting the required environment variables before running `claude`. If the self-hosted gateway is a Claude apps gateway, that team signs in with corporate SSO through `/login`.